A developer at a career coaching service needs his web page to react at two moments: when a client gets into the video call, so that he can start a timer, and when the call ends, so that he can show a booking form.

The Zoom Video SDK UI Toolkit, a pre-built video chat UI powered by Zoom Video SDK, exposes both moments as session events. `onSessionJoined` and `onSessionClosed` each take a callback, meaning a function to run when the event happens:

```javascript
uitoolkit.onSessionJoined(() => {
  console.log("Session joined");
});

uitoolkit.onSessionClosed(() => {
  console.log("Session closed");
});
```

He would replace the logging lines with his timer and his form. To stop listening, the Zoom plugin's reference in Anthropic's knowledge-work-plugins repository shows a matching pair of unsubscribe methods, which take the callback as their argument:

```javascript
uitoolkit.offSessionJoined(callback);
uitoolkit.offSessionClosed(callback);
```